**The API rejects a workspace membership change for an admin or billing member**

Organization admins and billing members have a role in each workspace of a Claude organization from the start, so adding them to a workspace or removing them from one is refused by the API. A Terraform configuration for Anthropic needs no membership resource to give them a workspace role. People with organization roles like user or developer are the ones to declare, and the Anthropic Terraform provider's resource for them is `anthropic_workspace_member`.